**Is the "graceful degradation" in Claude's Zoom plugin something Zoom does on its side? I assumed it was a built-in Zoom behavior that I could switch on.**

No, it is code you write yourself. The partner-built Zoom plugin for Claude, in the anthropics/knowledge-work-plugins repository, includes an authorization-patterns reference, and graceful degradation is one of its patterns. It handles partial permissions in a chain of Zoom API calls, meaning the case where the access token holds the scopes for some steps but not for others. The reference says its patterns are examples of how to structure authorization logic in your own backend, and that they are not Zoom's internal authorization mechanisms. To get the behavior, you implement the pattern in your own application.